**Feature request review: "always screenshot first, never run scripts"**

A product owner asked for two guarantees from an agent built on `claude-opus-5` and the Claude API's browser use tool (`browser_toolset_20260801`), a toolset of member tools executed by the application's own browser automation.

**Request 1: force a `screenshot` call at the start.** The proposed mechanism was a `tool_choice` of type `tool` naming `screenshot`. *Declined.* The API answers `invalid_request_error` when such a `tool_choice` names a member, and equally when it names `browser`. Neither the toolset nor one of its members can be forced this way.

**Request 2: keep `javascript_exec` off.** *Accepted.* Member settings belong in `configs`:

```json
{
  "type": "browser_toolset_20260801",
  "configs": { "javascript_exec": { "enabled": false } }
}
```

The reviewer noted how far `configs` can be extended. Keys other than member names are invalid. Inside a member's value, `enabled` and `defer_loading` are the only fields, so there is no room for something like a URL rule. Enabled members can't disagree on `defer_loading`, and switching every member off is rejected.

**Follow-up for the executor.** Restrictions enforced at run time reach the model as `is_error: true` results. A call to a member that is disabled or unimplemented gets text such as `Error: javascript_exec is not enabled in this environment.` A navigation to a disallowed scheme gets `Error: Navigation refused. Only http and https URLs are allowed.` The same result type already covers timeouts, stale or unknown element references, and calls skipped after an earlier failure in the turn.